**Questions developers ask about clients for Claude Models on Google Cloud (Anthropic managed)**

*Is there a dedicated client for this offering?*

Yes. Claude Models on Google Cloud (Anthropic managed) is the Claude API run by Anthropic and reached through a Google Cloud project, and its SDK client is `AnthropicGoogleCloud`. The client is in beta.

*What work does the client take over?*

It handles two jobs. It resolves your Google credentials, and it constructs the base URL from your project, location and workspace ID.

*My editor finds no `AnthropicGoogleCloud` in C#. Why?*

Several languages use their own name. C# calls it `AnthropicGoogleCloudClient`. Go exposes `googlecloud.NewClient()`, and Java has `GoogleCloudBackend`. PHP uses `Anthropic\GoogleCloud\Client`, Ruby uses `Anthropic::GoogleCloudClient`, and Rust uses `google_cloud::Client`.

*What do I install for C#, Go, PHP or Ruby?*

```bash
# C#
dotnet add package Anthropic.GoogleCloud
# Go
go get github.com/anthropics/anthropic-sdk-go/v2/googlecloud
# PHP
composer require anthropic-ai/sdk google/auth
# Ruby
gem install anthropic googleauth
```

The PHP and Ruby commands each name two packages: the Anthropic SDK and a Google authentication library.

*Can I skip the SDK and work from a terminal?*

The `ant` CLI is an alternative to the SDKs. Install it or update it to the latest version first.

*What happens with an outdated `ant`?*

A version that lacks support for Claude Models on Google Cloud (Anthropic managed) disregards the `ANTHROPIC_GOOGLE_CLOUD_*` environment variables. One of two outcomes follows. The request may go to the Claude API using any other credential you've set up, or it may fail with an authentication error. A reply from an old version is therefore no proof that the call went through your Google Cloud project.